**Our FAQ bot deliberates over "what are your opening hours?" How do we make those replies cheaper?**

Send those turns to Claude Fable 5.2 at a lower effort level. Effort is the Claude API parameter that controls thinking depth, with five levels: `low`, `medium`, `high`, `xhigh`, and `max`. The API default is `high`, and at `high` and above Claude Fable 5.2 thinks before almost every reply.

Rewording the prompt is the wrong tool here. In Anthropic's testing, a line asking for less thinking didn't stop Claude Fable 5.2 from thinking at `medium` effort and above. When easy requests take too long or cost too much, lower the effort for those turns.